### Which budget values get rejected?

*Building a form where staff type a spend limit for Managed Agents sessions. What input should I refuse up front?*

Claude Managed Agents (beta) returns a 400 error for these values:

- An `amount` that isn't a whole number of cents, such as `"25.00"`. Write $25 as `"2500"`.
- An `amount` that is zero or negative.
- A `currency` other than `USD`.
- A cap at or below the list cost the session has already consumed, meaning its spend at public list rates.

For the last case, read `usage.list_cost` and go a cent or more above it, since the reported figure is rounded. A valid $25 value:

```json
{ "type": "limit", "max_list_cost": { "amount": "2500", "currency": "USD" } }
```